**Page 2 of the Intuition Pumps Problem Ideation Document: what goes there?**

Page 2 is titled Critical Analysis. In the Intuition Pumps skill of Anthropic's bio-research plugin, Claude fills it with six parts:

- **Fixed vs. Floating Parameters**, separating what must stay constant from what can adapt.
- **Key Assumptions & Risk Assessment.**
- **Traps Avoided**, naming the pitfalls that were navigated around.
- **Alternative Approaches**, meaning a Plan B and a Plan C.
- **Literature Context.**
- **Next Steps**, which are the first 3 concrete experiments or analyses.

It follows Page 1, Core Idea, which describes the research project itself, and together they make up the 2-page document that closes the skill.